**Design note: two jobs that remain once the tunnel chart is installed**

*Scope: MCP tunnels on Claude Platform, deployed to Kubernetes with the Anthropic Helm chart. The feature is in research preview, so the team must request access before any of this applies.*

Our plan divides post-install ownership between the application team and the cluster operators.

**Application team: consume the servers.** An upstream MCP server is one that runs where the cluster can reach it and is listed under `gateway.config.routes`. The application team puts each upstream server to use by attaching it to a Managed Agent or to the Messages API. Both paths address the server as `https://<route>.<your-tunnel-domain>/<path>`, where `<route>` is a key from `gateway.config.routes` and `<path>` is whatever the server serves at.

**Cluster operators: keep the deployment safe.** Anthropic's security documentation for MCP tunnels addresses three subjects: hardening, credential rotation, and breach response. Operators own all three. Two chart-level decisions are already made:

- *Network restrictions.* The chart denies ingress to the proxy pod by default (`networkPolicy.ingress.enabled: true`). We will also set `networkPolicy.egress.enabled: true` and fill `networkPolicy.egress.mcpServers` with pod label selectors or CIDR ranges covering our upstream servers. Traffic from cloudflared to the tunnel edge is allowed separately through `networkPolicy.egress.cloudflaredEgressCIDRs`.
- *Token rotation.* We chose programmatic access, in which the chart's setup component authenticates through Workload Identity Federation under a federation rule scoped to `workspace:manage_tunnels`. Rotating the tunnel token then means incrementing `tunnel.tokenVersion` in `values.yaml` and upgrading with `--set setup.force=true`, because the setup component re-runs on upgrades only when forced. In this mode there is no API token to revoke.

**Open item.** Our breach procedure is unwritten. Operators will draft it from the breach response part of Anthropic's security guidance.